**Lab notebook: three rounds of a Claude cost search, annotated**

The app in this illustrative log is a Claude agent that answers inventory questions by calling lookup tools. The goal is lower cost at equal-or-better quality, judged by an eval.

*Before any run.* Two thresholds go on paper. The first is a named band around the score of the incumbent (the current configuration), inside which a candidate's held-out score has to land. The second is the margin by which a candidate must be strictly cheaper, with the pricing basis for that cost stated beside it. Every proposal also names the mechanism by which it expects to save, which is the third gate.

*Entry 1, a model swap.* Score inside the band, cost past the margin, predicted mechanism present. Adopted.

*Entry 2, an effort cut.* Cheaper as predicted, but the held-out score fell outside the band. Rejected. A colleague asked whether a one-setting change needs the full treatment. It does: model swaps, effort cuts and prompt edits all face the quality-band, cost-margin and mechanism gates alike.

*Entry 3, a prompt edit.* The prediction read "this edit removes duplicate lookups." The bill went down beyond the margin and the score held. The tool-call count, however, did not move, and fewer tool calls is exactly the evidence such a prediction requires. Rejected.

*Note on entry 3.* Turning down a cheaper run feels wasteful, yet nothing in the data explains why it was cheaper. A saving that arrives by some route other than the predicted one is an unexplained confound, and it will not survive contact with production.